# Troubleshooting: Claude is "organizing its thoughts" and my usage is draining quickly

**Symptom.** Deep into a long chat, Claude indicates that it is "organizing its thoughts," and your usage limit seems to be going faster than usual.

**What the message means.** Nothing is broken. The phrase shows that automatic context management is working. For users who have code execution enabled, Claude summarizes earlier messages when a conversation gets close to the context window limit (the amount of information Claude can work with in one chat), which lets the conversation continue with fewer interruptions. The feature requires code execution.

**Why usage falls faster.** Longer conversations that trigger automatic context management consume more of your usage limit, the budget for how much you can interact with Claude over a period of time.

**If you are close to the limit.** Try starting a new conversation instead of extending the long one. On paid plans there is a session limit that resets every five hours (verified Ultra accounts don't have it) and there are weekly limits. Settings > Usage shows how much of the current session you've used and when your next weekly reset occurs.

**If you have already hit the session limit or weekly limit.**

- Wait for the limit to reset.
- Upgrade your plan. The limits of the new plan take effect right away.
- Rely on usage credits, which can be purchased on paid plans including Pro, Max, Ultra, Team and seat-based Enterprise. When they are enabled, your work continues on credits and doesn't stop at the limit.